**Q: Somebody changed our single sign-on setup. Do Claude Enterprise audit logs track that, or only user logins?**

They track SSO configuration too. `org_sso_add_initiated` marks the start of an attempt to add SSO for the organization. `org_sso_toggled` is written when the organization's SSO connections are toggled, and its `sso_enforced` field says whether SSO is enforced. Toggling JIT provisioning produces `org_jit_toggled`, with `jit_provisioning_enabled` showing whether that feature is on.

Three events concern an individual connection and use the `sso_connection` entity: `org_sso_connection_activated` for a new connection, plus `org_sso_connection_deactivated` and `org_sso_connection_deleted` for existing ones. That entity's metadata gives `connection_type`, `state` and `domains`.